**Making a reply bubble appear while the model is writing**

To show a reply as it is being written, the Chat SDK × Claude Managed Agents quickstart in anthropics/claude-quickstarts starts a streamed `thread.post(asyncIterable)` the moment an `event_start` event arrives. That event announces the id of the `agent.message` to come. Each `event_delta` text fragment that follows is passed into the post, and the buffered `agent.message` finally closes it. This three-part delivery is switched on by a single query param when `src/managed-agents.ts` opens the Managed Agents event stream: `event_deltas: ["agent.message"]`.